**Renewing an expiring tunnel certificate by hand**

Nothing renews the server certificate automatically when the Anthropic Helm chart for Claude Platform MCP tunnels (research preview) runs with `setup.enabled: false`, since no CronJob is deployed. The operator issues a fresh 90-day certificate with `openssl`, working inside the `mcp-tunnel/` directory saved from installation. Reuse `data/ca.crt` and `data/ca.key`; do not create a new CA. The proxy reloads the certificate from its Secret mount once the files are applied to `mcp-tunnel-cert`.

```bash
export TUNNEL_DOMAIN=YOUR_TUNNEL_DOMAIN_HERE
openssl req -new -key data/tls.key -out /tmp/server.csr \
  -subj "/CN=${TUNNEL_DOMAIN}"
openssl x509 -req -in /tmp/server.csr \
  -CA data/ca.crt -CAkey data/ca.key -CAcreateserial \
  -out data/tls.crt -days 90 -extfile data/tls.ext

kubectl -n mcp-tunnel create secret generic mcp-tunnel-cert \
  --from-file=tls.crt=data/tls.crt --from-file=tls.key=data/tls.key \
  --dry-run=client -o yaml | kubectl apply -f -
```